Priya, who manages a product-history knowledge base, has to decide how strict her automated grader should be about dates. Is a missing month a failure? What about a wrong day?

Two verdicts in the Claude Cookbook guide to retrieval augmented generation (RAG), from July 2024, show where a Claude judge drew that line. In the recorded evaluation, Claude 3.5 Sonnet compared generated answers with reference answers. It failed one that gave June 20, 2024 as the date for both Claude 3.5 Sonnet and tool use, calling it a critical factual error because those were separate releases on different dates. It passed another that omitted the months of the Claude.ai and Claude iOS app launches, since the order, Europe and then Canada, was still right.

Priya can set the same standard: fail an answer that misstates a key fact, and accept an omitted detail when the substance holds.